**Workspace scoping of code execution containers**

Workspace scoping determines where a code execution container belongs. On the Claude API, the container that the code execution tool uses is scoped to the workspace of the request. The Files API follows the same rule, which matters because the two features work together: files that a Bash command leaves in `$OUTPUT_DIR` come back as `file_id` entries and are retrieved through the Files API.